Ingrid, on call for a weather data company, sees a burst of requests for the small public file that describes its remote MCP server. One crawler is fetching it again every few seconds, although the contents have not changed.

That file is an MCP Server Card, a publicly accessible metadata document for discovering a remote Model Context Protocol server. SEP-2127 (created 2026-01-21, now Final) addresses denial of service with one recommendation for each side: servers SHOULD rate-limit discovery endpoints, and clients SHOULD respect cache headers.

On her side, Ingrid puts a rate limit on the card's endpoint, whose recommended location is `<streamable-http-url>/server-card`. She can also ask the crawler's author to honor the cache headers on the response instead of refetching. The normative caching requirements are kept in the `modelcontextprotocol/experimental-ext-server-card` repository.